**Q: Two of our Security posture controls have no attestation. One is rated `passed`, the other `not_attested`. Why the difference?**

They are different kinds of control. An attestation is a person's recorded statement about a control on the claude.ai Security posture page, and what happens without one depends on what decides the result.

An automatic control, such as `sso_enabled`, has a check that compares the current value with the recommended value. With no attestation in effect, its result follows that check, which explains your `passed`.

A manual control, such as `oauth_conditional_access`, depends on a person because Anthropic cannot read the setting. With no attestation in effect, it is Not attested, which the Compliance API results endpoint reports as `not_attested` in `rating`.